The default-TTL manual caching request in the Claude API TypeScript SDK caches a system prompt for 5 minutes. TTL means time-to-live, the lifetime of the cache entry. The request supplies `system` as an array holding one text block, and that block carries `cache_control: { type: "ephemeral" }`. Because no `ttl` appears, the 5-minute default applies.

```typescript
const response = await client.messages.create({
  model: "claude-opus-5-6",
  max_tokens: 16000,
  system: [
    {
      type: "text",
      text: "You are an expert on this large document...",
      cache_control: { type: "ephemeral" }, // default TTL is 5 minutes
    },
  ],
  messages: [{ role: "user", content: "Summarize the key points" }],
});
```